`console.anthropic.com`, the former address of the Claude Console, began redirecting to `platform.claude.com` on January 12, 2026. Anthropic made the move as part of its Claude brand consolidation. Because the redirect was automatic, existing bookmarks and links that pointed at the old address continued to work and led to the Console at its new location.